**Q: Could the length of my instructions be why Claude reasons so often? Is there wording that reins it in?**

Yes, on models running adaptive thinking (Claude 4.6 and later and Claude Mythos Preview support it), a large or complex system prompt can lead Claude to think more often than you want. One remedy is to tell it when thinking is worthwhile:

```text
Thinking adds latency and should only be used when it will meaningfully improve
answer quality - typically for problems that require multistep reasoning. When in
doubt, respond directly.
```

Depending on the model, the effort level can be the better control. On Claude Fable 5.2, lower effort instead of adding this prompt. On Claude Sonnet 5.6, try `low` effort first.